If you'd rather drop your personal decision about whether Claude Code sessions connect automatically to Remote Control (access to a local session from claude.ai/code or the Claude app), you can hand it back. Your organization's admin default then applies, or Claude Code's own default if no admin has set one. Should that default be on, a terminal session prompts you before auto-connect is switched on. To get this behavior, run `/config` and set **Enable Remote Control for all sessions** to `default`. Note that neither default triggers auto-connect while only `DISABLE_TELEMETRY` or `DO_NOT_TRACK` is set.